Three candidate vaults exist at a courier cooperative, and the developer of its Claude route-notes summarizer has been guessing from their names which could hold the company's own key. Customer-managed encryption keys (CMEK) for Claude have a pre-check that settles it. Run it in the Azure CLI or Cloud Shell:

```bash
az keyvault show --name <your-vault-name> \
  --query "{sku:properties.sku.name, rbac:properties.enableRbacAuthorization, purge:properties.enablePurgeProtection, pub:properties.publicNetworkAccess, net:properties.networkAcls.defaultAction, ipRules:properties.networkAcls.ipRules, uri:properties.vaultUri, tenantId:properties.tenantId}"
```

A usable Azure Key Vault returns `true` for both `rbac` and `purge`. Its `pub` value is `"Enabled"`, since private endpoints aren't supported. For `net`, either `"Allow"` works, or `"Deny"` with Anthropic's outbound IP addresses present in `ipRules`. An AES key additionally needs `sku` to be `"premium"`; `"standard"` supports only software-protected RSA keys. Once a vault passes, copy its `uri` and `tenantId`.